**We launch one container per Claude Managed Agents session, with `ant beta:worker run` as the entrypoint. What changes now that sessions will attach memory stores?**

Change the image and keep the host side. `ant beta:worker poll --on-work`, or the SDK poller, continues claiming work items on the host. The `ant` CLI worker doesn't mount memory stores, so rebuild the per-session image around the SDK worker in Python, TypeScript or Go. Its entrypoint constructs `EnvironmentWorker` and calls `handle_item()`, which services one already-claimed item. In TypeScript, where `controller` is your abort controller, the call is:

```typescript
new EnvironmentWorker({ client, workdir: "/workspace", signal: controller.signal }).handleItem()
```

Wire SIGTERM and SIGINT to cancellation, here `controller.abort()`, so a stopped container still uploads its changes. The image also needs a writable `/mnt/memory`.